Reordering a Claude API prompt so that a fixed style guide comes before each customer's message makes the opening of the request identical from call to call. The model now sees the content in a different order, so an eval has to confirm that results hold up. This static-first layout is the basis for prompt caching, which is placed with `cache_control` markers. Those markers belong where a considered design puts them, and scattering them by guesswork is to be avoided.